`messages.pop()` removes the last `user` message in Anthropic's Python loop for async tools on the Claude Messages API so that it can be rebuilt. This happens when Claude's response was left out of the history, for instance because it was empty.

```python
if last_results:  # results in the last message, with no response after them
    messages.pop()
for result in results:
    last_results[result["tool_use_id"]] = result
messages.append({"role": "user", "content": list(last_results.values())})
```

Merging by `tool_use_id` lets a call's newer result replace the older one. That is right when a final result follows a first `running` result. Loops that send progress updates need different rules.